# Troubleshooting a local two-way webhook channel in Claude Code

These entries apply to a TypeScript channel (an MCP server that pushes events into a Claude Code session) running under Bun on `localhost:8788`, with inbound chat on `POST /` and replies on `GET /events`. Channels are in research preview. Team and Enterprise organizations must enable them explicitly, and Claude Code silently drops events that organization policy blocks.

**The request returns 403 `forbidden`.** The handler begins with this guard:

```ts
const local = /^(localhost|127\.0\.0\.1)(:\d+)?$/i.test(req.headers.get('host') ?? '')
if (!local || req.headers.has('origin')) return new Response('forbidden', { status: 403 })
```

Either the request carried an `Origin` header or its `Host` wasn't `localhost` or `127.0.0.1`. The refusal is deliberate: browsers attach `Origin` to a POST or a cross-site read, and DNS rebinding produces a non-local `Host`.

**The request returns 405 `POST only`.** Apart from `GET /events`, only POST is accepted. An accepted POST is forwarded to Claude with a fresh incrementing `chat_id` and answered with `ok`.

**Messages arrive but the reply tool is never used.** Check the options passed to `new Server({ name: 'webhook', version: '0.0.1' }, ...)`. The `tools: {}` entry enables tool discovery, and `instructions` says how to route an answer:

```ts
capabilities: {
  experimental: { 'claude/channel': {} },
  tools: {},
},
instructions: 'Messages arrive as <channel source="webhook" chat_id="...">. Reply with the reply tool, passing the chat_id from the tag.',
```

Confirm also that the tool handlers are registered before `await mcp.connect(new StdioServerTransport())`.

**Replies never show up in a chat app.** This example doesn't contact one. It broadcasts to Server-Sent Events listeners on `GET /events`, served with `Content-Type: text/event-stream` and `Cache-Control: no-cache`, which you can watch with `curl -N localhost:8788/events`. To bridge a real platform, replace the broadcast with a POST to that platform.